# Getting your Agent Skill ready for enterprise security review: notes for authors

You wrote an Agent Skill, a directory with a `SKILL.md` file and any referenced markdown, scripts or resources that Claude works from. Being an employee does not exempt it from review. The enterprise review checklist covers every Skill before deployment, whether an internal contributor or a third party wrote it.

**Expect every file to be read.** Reviewers go through `SKILL.md`, each markdown file it references, and all bundled scripts and resources. They also run your scripts in a sandboxed environment and compare the outputs with the Skill's description, so make sure the two agree.

**Take secrets out.** An API key, token or password must never appear in Skill content. Hardcoded credentials are rated a High concern because they end up exposed in Git history and in the context window. Supply them through environment variables or a secure credential store.

**Find your own network calls first.** URLs, API endpoints, and `fetch`, `curl` or `requests` calls are also rated High, since they could carry data out. Reviewers search both scripts and instructions for these patterns, and you can run the same search from the Skill directory:

```bash
grep -rnE 'http|requests\.get|urllib|curl|fetch' .
```

For each external URL that turns up, a reviewer verifies that it points to an expected domain.

**Know what the Skill asks Claude to run.** The review lists every bash command, file operation and tool reference in your instructions. A Skill that uses file-read tools and network tools together is assessed for their combined risk, so be ready to explain why yours needs both.